**My agent summarizes old messages itself to keep the history short. After that, Claude's task budget seems to start over. How do I stop that?**

Send the optional `remaining` field. On the Claude API, a task budget (beta header `task-budgets-2026-03-13`) is an advisory token allowance for an agentic loop, set as `task_budget` in `output_config`. When your own code compacts or rewrites the message history between requests, as your summarizer does, the server retains no record of what was spent before that change. Since `remaining` defaults to `total` when omitted, the countdown resets. Put `remaining` in `task_budget` on the next request, and the countdown picks up from where it stood. Server-side compaction during a turn behaves differently: it does not reset the budget.